The connector URL for a Claude Enterprise MCP tunnel is the address that an Owner uses to add a private Model Context Protocol (MCP) server as a custom connector in claude.ai. It has three inputs. The tunnel domain belongs to the tunnel, the route name is placed in front of it as a subdomain, and the server's path follows. With tunnel domain `abc123.tunnel.anthropic.com`, route `docs` and path `/mcp`, the result is:

```
https://docs.abc123.tunnel.anthropic.com/mcp
```